**Blocking a skill with `UserPromptSubmit`**

A `UserPromptSubmit` hook in Claude Code can block a prompt, including one that is a skill or custom command you typed. When it does, the command doesn't run. Skills can inject shell commands using the `` !`<command>` `` syntax, and because the blocked command never runs, those injected shell commands don't execute either.